**Q: A `Bash` call in my TypeScript Agent SDK app had `timeout: 900000`, yet the build didn't get 15 minutes. Why, and how do longer jobs work?**

For a foreground command, the `Bash` tool's `timeout` is capped at 600000 ms (10 minutes) by default, and higher values are clamped. Your 900000 became 600000.

Background commands follow different numbers. With `run_in_background` on Claude Code v2.1.285 or later, `timeout` is the background time limit. It is 1800000 ms (30 minutes) when omitted and is capped at 7200000 ms (two hours) unless that cap is raised. This input gives a build one hour in the background:

```typescript
const input: BashInput = {
  command: "npm run build",
  run_in_background: true,
  timeout: 3600000
};
```